**Q: I maintain some old Claude code that starts Claude's reply for it inside the prompt text. How did that technique translate to the Messages API back then?**

This technique is mid-response prompting, where the developer supplies the start of the reply and Claude continues it. The Claude documentation used as the knowledge base in the Claude Cookbook guide "Retrieval augmented generation" (July 2, 2024) described a different method for each API. With the Text Completions API, a developer pre-filled part of the response in the prompt itself. With the Messages API, Claude continued a response when the last message had the assistant role. That documentation was written for older models, so read this as a description of July 2024 behavior rather than guidance for current models.